**`--exec` (Claude Code CLI)**

`--exec` runs a shell command as a PTY-backed background job, meaning one backed by a pseudo-terminal, instead of starting a Claude session. To launch such a job from the shell, use it with `--bg`, the Claude Code flag that otherwise starts a session as a background agent.

```bash
claude --bg --exec 'pytest -x'
```

This runs `pytest -x` as the background job.